For `max_tokens`, the output limit of a Messages API request, 64k tokens is a reasonable default to start from when Claude Opus 5 or Claude Opus 4.8 runs at `xhigh` or `max` effort. The figure is meant to be tuned afterward. A large limit gives the model room to think and to act across subagents and tool calls.

```json
{
  "model": "claude-opus-5",
  "max_tokens": 64000,
  "output_config": {"effort": "max"}
}
```